An analyst at a logistics firm has two ranked lists of shipping-policy passages, produced by two search methods. She wants one number per passage that she can compute in a spreadsheet and sort on.

Reciprocal rank fusion (RRF), taught in Claude Academy's course Building with the Claude API for merging vector and BM25 search results, supplies that number:

```
RRF_score(d) = Σ(1 / (k + rank_i(d)))
```

Here `d` is a document or text chunk, `k` is a constant (often 60), and `rank_i(d)` is the rank of `d` in the i-th ranking. The sum has one term per ranking. The analyst lays out a table with one row per passage and one rank column per search method, computes a term for each column, and adds the terms. A higher RRF score means a more relevant chunk, so she sorts in descending order.